Before a long flight, a developer wants someone to look into why her podcast show-notes tool, built on the Claude API, is slow. She won't be reachable to approve anything.

`/claude-api latency-optimize` can work unattended, and the limits in her request govern it:

```
/claude-api latency-optimize find what you can, I'm out for two hours, keep it under fifty dollars
```

The fifty dollars is consent to spend up to that amount and nothing beyond it. The two hours are a limit as well. The workflow asks no questions, says briefly which credential variable and base URL the runs use, and records its assumptions in the report.

Had she named no budget, it would do only unbilled work, such as reading code and profiling, and leave the paid measurement as a single step ready for her approval. While she is away, her application's files stay unchanged and changes come back as patch files.